**Q: I use Claude Code with a screen reader. It used to be hard to tell which option I had selected, and I sometimes ran the wrong slash command. Has that improved?**

Claude Code 2.1.345 (December 10, 2026) improved screen reader mode on both counts. MCP questions and forms, tabs and `/diff` began saying what's selected. For commands, Up and Down move through the `/` and `@` suggestions, and Enter runs a command only if you arrow to it or type its full name, so a partly typed name alone doesn't run anything. The same release made Ctrl+C clear the text field in prompts.